**Q: My vector search works fine as a plain Python function. How do I hand it to a Claude agent in LangChain, and how do I say when it should be used?**

Decorate the function with LangChain's `@tool` and describe its purpose in the docstring. The Claude Cookbook tutorial "Claude RAG agents with LangChain v1", published March 14, 2024, did this with `langchain` 0.1.11:

```python
from langchain.agents import tool

@tool
def arxiv_search(query: str) -> str:
    """Use this tool when answering questions about AI, machine learning, data
    science, or other technical questions that may be answered using arXiv
    papers.
    """
    xq = embed.embed_query(query)
    out = index.query(vector=xq, top_k=5, include_metadata=True)
    results_str = "\n\n".join([x["metadata"]["text"] for x in out["matches"]])
    return results_str

tools = [arxiv_search]
```

The function takes a string and returns a string, and its docstring states which questions call for it. `embed` is a `VoyageEmbeddings` object and `index` is a Pinecone index. The `tools` list is one of the things the agent is created from.